`test_mcp_calculator.py` is described in the e2e-tests README of the Claude Agent SDK for Python as testing MCP (Model Context Protocol) integration with calculator tools. The README lists six tests in it. `test_basic_addition` verifies that the add tool executes correctly, `test_division` tests division with decimal results, `test_square_root` validates square root calculations, and `test_power` tests exponentiation. `test_multi_step_calculation` verifies that multiple tools can be used in sequence, and `test_tool_permissions_enforced` ensures that the permission system works correctly.